**What kind of headings should I expect in a Field monitor digest? Something like "3 posts on agents"?**

That style is the one its prompt rules out. Field monitor, the Claude Managed Agents quickstart that writes a weekly brief on a technical topic, is told to sort what it finds into clusters, groups of posts that share a theme, and to name each cluster after the claim or shift that it represents.

The prompt gives a contrasting pair. A good name is "inference-time scaling beats more params for reasoning". A poor one is "5 papers about o-series models". The first says what changed, and the second only counts items on a subject. Grouping follows theme and not source, so an arXiv paper and a Hacker News post that make the same point belong in the same cluster.